Other people may read a meeting prep document without the conversation that produced it, and the advisor may screen-share parts of it. For that reason the file uses the advisor's voice, or none, and contains no first-person reference to Claude, even when it never reaches the client. The requirement is one of the output rules of the `/pre-meeting` skill, which Anthropic includes in its Claude for Financial Advisors plugin for Claude Cowork.